# Change request: roll the tunnel pods onto a new tool-managed connect token

**System:** Claude Enterprise MCP tunnel, installed with Helm. A secrets tool writes the connect token into a Kubernetes Secret.

**Reason:** The connect token leaked and an Owner revoked it. Each cluster or host that uses a revoked connect token disconnects until it receives a new one.

**Responsibilities**

- *Owner:* creates a token under **Connect tokens** for each cluster or host that used the leaked token, and sends it through the secrets manager.
- *Engineer:* deploys each token.

**Why this change creates no new Secret**

Helm installs have two procedures, separated by who stores the token. A team that stores the token itself moves `tunnel.connectTokenSecret` to a new Secret. This install uses a secrets tool, so the existing Secret remains and only `tunnel.tokenVersion` changes.

**Plan**

1. Have the secrets tool write the new token.
2. Confirm that the Secret holds it.
3. Edit `tunnel.tokenVersion` in `values.yaml`. Any new value works, and the change restarts the pods.
4. Apply the change.
5. Wait until no old pod is left and each new pod is Ready. On Helm, a Ready pod is connected to Anthropic.

**Constraint:** The leaked token must never be written back to the Secret.

**Other tooling:** An install managed with Argo CD or `kubectl apply` (including Kustomize) follows the Helm instructions wherever its tool has none of its own.

**Follow-up:** If the tunnel's certificate authority (CA) was revoked, calls keep failing until it is replaced. Replace the CA once the new connect tokens are deployed.